An elementary literacy coach reviews a stack of support packets for struggling readers. They are full of story maps and guiding questions, yet the same children are still not understanding what they read. The English language arts (ELA) reference of `k12-lesson-differentiation`, one of Anthropic's agent skills for Claude for Teachers, describes this pattern. It treats decoding and reading fluency as hard prerequisites for comprehension work, not as gaps that comprehension scaffolds can compensate for. In its words, "A student who cannot decode the text fluently cannot be scaffolded into comprehension of it." The reference names applying comprehension scaffolds to a student whose root problem is foundational as the most common failure mode in K–5 below-level differentiation. Its remedy is a check made before scaffolds are chosen: is the likely barrier decoding/fluency, or comprehension/vocabulary?